# Session and media hooks in the Zoom Video SDK for React

The package `@zoom/videosdk-react` exposes Zoom Video SDK state to React apps through custom hooks. Its `src/hooks/` directory contains seven of them: `useSession`, `useSessionUsers`, `useMyself`, `useVideoState`, `useAudioState`, `useScreenshare` and `useScreenShareUsers`. The complete `VideoCall` example in the Zoom plugin's React hooks reference (anthropics/knowledge-work-plugins, `partner-built/zoom-plugin`) uses all seven, and three of them show how a call is joined and controlled.

Joining belongs to `useSession`. The component's three string props, `topic`, `token` and `userName`, become the first three arguments of the call `useSession(topic, token, userName, undefined, undefined, { disableVideo: false, disableAudio: false })`. The first `undefined` stands for no session password, and the second keeps the default idle timeout. The options object leaves neither video nor audio disabled.

Audio comes from `useAudioState`, and the example treats it in two stages. While `isCapturingAudio` is false, the user sees a "Join Audio" button wired to `toggleCapture`. Once audio is being captured, that button gives way to one wired to `toggleMute`, whose label depends on `isAudioMuted`. Video comes from `useVideoState` and needs a single button, which calls `toggleVideo()` with no arguments and takes its label from `isVideoOn`.

```tsx
const { isVideoOn, toggleVideo } = useVideoState();
const { isAudioMuted, isCapturingAudio, toggleMute, toggleCapture } = useAudioState();
```

```tsx
{!isCapturingAudio ? (
  <button onClick={toggleCapture}>Join Audio</button>
) : (
  <button onClick={toggleMute}>
    {isAudioMuted ? '🔇 Unmute' : '🔊 Mute'}
  </button>
)}

<button onClick={() => toggleVideo()}>
  {isVideoOn ? '📹 Stop Video' : '📷 Start Video'}
</button>
```